Amara already maintains a `server.json` file for her Model Context Protocol (MCP) server. Hearing about MCP Server Cards, she worries that she will have to learn a second, unrelated schema and keep two conflicting descriptions in step by hand.

The charter of the MCP Server Card Working Group addresses that concern. It says the Server Card format should stay as close as possible to a subset of `server.json`. To keep the two from drifting apart, coordination between the Server Card Working Group and the Registry Working Group (Registry WG) is required to avoid divergence. The wording is "as close as possible to a subset", so Amara can expect the design to aim for overlap with `server.json`, though the charter does not promise an exact match.